`update` is listed for four Claude Admin API resources in the SDK. Under `client.beta.organization` in Python spelling, they are `.users` (organization members), `.workspaces`, `.workspaces.members` and `.api_keys`. The method is absent from `.service_accounts`, `.federation.issuers` and `.federation.rules`, which list `create`, `list` and `archive` alone. Those three are also OAuth-only, meaning that they take an `org:admin` bearer token and reject API keys.